**Automatic copy in version 5.11492.0 or later**

Starting with Claude Desktop 5.11492.0, the automatic copy of earlier third-party sessions on 3P brings more than chats, tasks, and Code sessions. Projects, live artifacts, and other migrated items come along with them. If the copy ran on an earlier version, it omitted some items or brought them over differently. Updating the app afterward leaves whatever already arrived unchanged, though the update can add some of the items that were missing.